**Where paused turns can be resumed**

An appliance maker writes its service manuals with Claude and is choosing a cloud for the next version of the tool. Manuals run long, so the architect requires that a reply which stops early can be continued. Her shortlist has Google Cloud, Microsoft Foundry and AWS.

Resumable Messages (beta header `resumption-2026-10-08`) meets the requirement, and it is in beta on each of these platforms:

- Claude API
- Claude Platform on AWS
- Claude Models on Google Cloud, both Anthropic managed and Google managed
- Microsoft Foundry
- Amazon Bedrock
- Amazon Bedrock (bedrock-runtime)

The restrictions concern Bedrock. Neither Bedrock option offers Resumable Messages in AWS GovCloud. On bedrock-runtime the feature works through InvokeModel only, so a design that calls Converse would have to change to InvokeModel before it could resume a turn.